**Q: We left one plugin in our marketplace without a SHA on purpose, and the nightly bump-plugin-shas job keeps pinning it. How do we stop that?**

Add the plugin's name to the `sha-exempt` input. In the `bump-plugin-shas` action from anthropics/claude-plugins-community, `sha-exempt` lists deliberately unpinned plugin names that the action should skip. Without that listing, the nightly run re-pins them, which is what you are seeing. The input is empty by default. It is the same list that the companion `validate-plugins` action uses, so supply the same names to both. Use it only for entries that have no SHA; holding an existing pin in place is the job of a different input, `freeze-shas`.